Managing an organization's workspaces through the Claude API takes five beta Organization calls. To see them all, send `GET /v1/organizations/workspaces` (List Workspaces). To add one, send `POST` to that same path (Create Workspace). To read or change a specific one, send `GET` or `POST` to `/v1/organizations/workspaces/{workspace_id}` (Get Workspace and Update Workspace). To archive it, send `POST /v1/organizations/workspaces/{workspace_id}/archive` (Archive Workspace).